**Sorting exercise: does it get a round?**

The setting is a Claude-powered coding assistant being hill-climbed: each round applies one change, reruns a fixed eval, and keeps or reverts. The noise floor is the smallest effect the eval can tell apart from chance. Sort each candidate.

| Candidate | Verdict |
|---|---|
| A. Change the `effort` setting, a one-line diff with a large expected effect | Run it |
| B. Rewrite a tool description instead of the prompt, in round 1 | Run it |
| C. Six hunks that all stop premature "done" claims | Run it as one change |
| D. A formatting fix and a retry fix in one patch | Split it |
| E. A synonym swap that the loop's operator wrote by hand | Skip it |
| F. The same synonym swap, requested explicitly by the user | Run it, with a warning |

**A.** Effect is what counts. A setting, a new tool or one missing fact can be a full fix.

**B.** An analyzer subagent may propose another lever, such as a tool description or an API parameter. Early on especially, learning where the headroom lies can be worth the round.

**C and D.** One change means one hypothesis in one patch, kept or reverted entirely. D holds two hypotheses. Only the breadth pass bundles unrelated fixes, and it is reserved for gaps individually too small to measure.

**E and F.** The detectability rule covers hand-written changes just as it covers analyzer proposals. The exception is a fix the user named; the round's status message then says it may land inside the noise floor.